"Restrict to specific directories" is one of the common configuration recipes in the Anthropic Sandbox Runtime (srt) README. Its `allowedDomains` list is empty. On the filesystem side it denies reads of `~/.ssh`, allows writes to `.`, `src/` and `test/`, and denies writes to `.env` and `secrets/`.

```json
{
  "network": {
    "allowedDomains": [],
    "deniedDomains": []
  },
  "filesystem": {
    "denyRead": ["~/.ssh"],
    "allowWrite": [".", "src/", "test/"],
    "denyWrite": [".env", "secrets/"]
  }
}
```